**What Claude receives from an async hook**

`additionalContext` and `systemMessage` are the fields of an async hook's JSON response that Claude Code delivers to Claude. An async hook is a command hook running in the background with `"async": true`. After it exits, both fields reach Claude on the next conversation turn, with an exception for repeated `SessionStart` output. Neither field's text is shown to you in the terminal.